When an OpenAI setting seems to change nothing after code is pointed at Claude, it may be one that Anthropic's OpenAI SDK compatibility layer disregards. Among generation controls, that covers `presence_penalty`, `frequency_penalty`, `logit_bias`, `seed`, `prediction` and `reasoning_effort`. Log probability requests through `logprobs` and `top_logprobs` are dropped too, along with `audio` and `modalities`. The remaining ignored request fields are `metadata`, `store`, `user` and `service_tier`.